**What counts as "(local mode)" in the HIPAA setup?**

In Anthropic's HIPAA configuration for Claude Enterprise organizations, "(local mode)" labels a local session, as distinct from a cloud session. A local session runs in one of three places:

- Claude Code in the terminal
- Claude Code in the Code tab of Claude Desktop
- Cowork in Claude Desktop

So "Claude Code (local mode)" refers to the terminal and the Code tab, and "Cowork (local mode)" refers to Cowork in Claude Desktop. The Claude Code extensions for VS Code and JetBrains are not part of (local mode). They continue to work with the HIPAA configuration applied, but your Business Associate Agreement (BAA) doesn't cover them.